A garden-center franchise wants to know which Slack channels were untouched before its rollout script configured Claude there. The developer keeps a hand-made "first time" flag in a database that often drifts.

The Claude Tag Activity Feed already gives a signal. In a `ccr_agent_updated` event, `updated_fields` can hold `is_virtual` beside the changed settings. It isn't a setting. It means that nobody had stored a setting or attached a Bundle there before the script's request to the Claude Tag API (beta, Claude Enterprise only).

It appears for a channel that had no settings when it was set up, for example by Claude's first use, a person adding Claude, or the API. It also appears for a workspace in which Claude was never used, unless connecting its Enterprise Grid set it up. A reply mode chosen in Slack and a code channel's starting model don't count as stored settings.